An accounting software vendor wants to compare older and newer models on its expense-categorizing agent, and needs exact IDs for the test matrix. Guessing at names from a pattern risks testing a model that isn't supported.

Claude Managed Agents (beta, header `managed-agents-2026-04-01`) supports seven Opus models:

- `claude-opus-5-6`, `claude-opus-5-5`, `claude-opus-5`
- `claude-opus-4-8`, `claude-opus-4-7`, `claude-opus-4-6`
- `claude-opus-4-5-20251101`

It supports four Sonnet models:

- `claude-sonnet-5-6`, `claude-sonnet-5-5`, `claude-sonnet-5`
- `claude-sonnet-4-6`

Only one of these eleven IDs carries a date suffix, `claude-opus-4-5-20251101`, so the matrix should spell it in full. The two lists are not parallel: Opus has four supported 4.x models, whereas `claude-sonnet-4-6` is the only 4.x Sonnet. Fable, Mythos and Haiku models are also supported, should the vendor widen the comparison.